**Q: AI coding agents: still mostly experiments, right? I can't imagine many companies let them near production code.**

Anthropic's 2026 State of AI Agents Report found the opposite. More than 9 in 10 organizations used AI to assist with coding, and 86% had moved beyond experimentation and were deploying AI coding agents for production code. Enterprises led adoption at 91%, compared with 83% for small and mid-sized businesses. The report concludes from these numbers that coding agents have moved from experimental to mainstream, with the majority of organizations already deploying them in production environments.